**Decision guide: producing ad visuals with the ad-manager skill**

The ad-manager skill, part of Anthropic's Small Business plugin, sets out what Claude should deliver when an ad needs artwork. The choices depend on what is connected and what the owner has already supplied.

**Is Canva connected?**
If it is, Claude is told to generate the asset. If it is not, the deliverable is a creative brief, a written specification of the visual. The brief goes to the owner or their designer, and the skill counts it as complete work.

**What goes in the brief?**
The skill's sample, written for a made-up company, uses eight fields: message, format, visual, text on art, secondary text, brand, things to avoid, and deliverables.

**Are brand colors, logo and fonts on file?**
If they are, Claude confirms them against what the owner has actually used before. If none is on file, the instruction is to ask once and note it, rather than pick something.

**Would the ad show a price, guarantee, discount or credential?**
It goes in only if the owner has said it. Claude is told never to invent any of these, and the skill treats the rule as a matter of legal exposure rather than style preference.

**Which sizes are needed?**
The minimum is the square and the vertical. The skill gives two reasons: most of the cheap impressions are found in vertical placements, and a square image stretched into a vertical slot looks like a mistake.